**Q: Could I split the work, with cluster A routing to our ticketing MCP server and cluster B routing to our wiki MCP server, both behind the same Claude Enterprise MCP tunnel?**

No. The installs of one tunnel can't carry different route sets. Any connected tunnel client can receive a request, so a call meant for the wiki server may land on cluster A just as well as on cluster B. Give every install the same routes, covering both servers.

Your MCP servers have a matching obligation. A session can start through one install and continue through another, so each MCP server must accept a request for a session that started through a different install.